**Allowing Chat, tasks and Code in Claude Desktop on 3P**

To decide whether Chat, tasks and Code are allowed in Claude Desktop on 3P (third-party), an administrator uses three Capabilities keys. Chat is allowed through `chatTabEnabled`. The setting shown as "Allow tasks" maps to `coworkTabEnabled`. Code is allowed through `isClaudeCodeForDesktopEnabled`. A fourth setting in the same category, Desktop home, has the key `desktopHome`. Each of them can be used with the Admin Console as well.